# Decision guide: when the Zoom plugin's Qt/GTK Integration (Linux) pattern applies

The Zoom plugin is a Claude plugin for planning, building and debugging Zoom integrations. It lives at `partner-built/zoom-plugin` in the anthropics/knowledge-work-plugins GitHub repository. Its `video-sdk` skill includes a short example titled "Qt/GTK Integration (Linux)", which covers one specific way of using the Zoom Video SDK for Linux.

**Does the pattern fit the project?**

The example states its condition in one sentence: "Use this pattern when you are embedding the Linux SDK into an existing native desktop UI." Two questions follow from that condition:

1. Is the SDK in use the Linux version of the Zoom Video SDK?
2. Is it being embedded into a native desktop interface that already exists, such as an app built with Qt or GTK?

When both answers are yes, this is the pattern to follow.

**What does choosing it involve?**

The example assigns three responsibilities to a native UI app:

| Area | What the app should do |
|---|---|
| Lifecycle | Integrate SDK init/join (the SDK's initialization and join steps) into the app's own lifecycle |
| Display | Render video into the app's window surface |
| Concurrency | Handle threading carefully |

The example is a brief outline of these responsibilities and contains no code.

**What if the right product is still undecided?**

A developer who has only an app idea can begin with the Zoom plugin's `/start` workflow, which routes the idea to the right Zoom product and build path.